# Code review: a shared credential helper for Claude Desktop on 3P plugin marketplaces

An administrator proposed this shell script as the `credentialHelper` executable for two plugin marketplaces, one in a Bitbucket Data Center git repository and one a `url` marketplace served over HTTPS. It was saved in the user's home folder.

```sh
#!/bin/sh
token=$(cat "/opt/acme/tokens/$1")
echo "{\"token\": \"$token\"}"
```

**`$1` is always empty.** Claude Desktop on 3P starts a marketplace helper without arguments and doesn't identify the marketplace. Two credentials need two helpers.

**The output shape is wrong.** A `{"token": …}` object belongs to an inference credential helper and doesn't work for marketplaces. The JSON form that a marketplace helper may print is a flat object of HTTP headers, valid only for `url` sources, and all of its headers are sent on each request to that marketplace:

```json
{"Authorization": "Bearer …", "X-Tenant": "acme"}
```

If the `url` host needs just the bearer, a bare token is enough, since it arrives as `Authorization: Bearer <token>`. The lines `authtype=Bearer` and `credential=<token>` also produce a bearer header.

**Bitbucket Data Center needs its username.** For git, a bare token is sent as the password for `x-access-token`, which suits GitHub, GitLab and Azure DevOps. This host expects `x-token-auth`, so print `username=x-token-auth` and `password=<token>` lines.

**Move the file.** Install helpers in a folder that only administrators can modify. The script also won't suit every operating system, and an entry accepts one `credentialHelper` path. With device management, each system's profile or registry policy carries its own path; in the Enterprise Admin Console, per-group permission policies give each group a separate marketplace list.

**For a later version:** if the helper requests its token from a server, note that the `HTTPS_PROXY` and `HTTP_PROXY` values it receives are those for the marketplace's host. A different proxy must be set within the executable.